**I'm writing `Authorization: Bearer` to look up our SWA trust domain for the Claude issuer URL. Right header?**

No. The Idira Secrets Manager API call uses the `Token token="..."` form with a Secrets Manager access token, plus a specific `Accept` header:

```bash
curl -sS "https://acme.secretsmgr.cyberark.cloud/api/swa/trust-domains/prod.example.com" \
  -H "Authorization: Token token=\"$TOKEN\"" \
  -H "Accept: application/x.secretsmgr.v2+json"
```

Substitute your tenant subdomain for `acme` and your Secure Workload Access (SWA) trust domain name for `prod.example.com`. In the response, locate `jwt.discovery_endpoints.oidc_discovery_url` and drop `/.well-known/openid-configuration` from its end. What remains is the issuer URL that you register with Claude Workload Identity Federation.